`client.beta` and `betas` work together to enable a Claude API beta feature on a message in the Anthropic TypeScript SDK. The `beta` property of the client gives access to most beta API features, and the `betas` field lists the beta header of the particular feature to enable. This request uses both, with the header for context editing:

```typescript
const client = new Anthropic();
const response = await client.beta.messages.create({
  model: "claude-opus-5-6",
  max_tokens: 1024,
  messages: [{ role: "user", content: "Suggest a name for a bakery." }],
  betas: ["context-management-2025-06-27"]
});
```